"Create a volunteer management system" is a Claude Academy use case in the Operations category. It takes about 15 minutes and is done in Claude. In it, a nonprofit uses Claude to produce four kinds of volunteer program material: role descriptions, onboarding processes, communication templates and tracking tools. The aim of this documentation is to professionalize how the organization manages volunteers and to help the program scale effectively.